One extra line in a TypeScript request is enough to make the Claude API cache the request's last cacheable block. The line belongs directly in the object passed to `client.messages.create`, and the mode that it activates is called automatic caching, the simplest way to use prompt caching. Its exact text is `cache_control: { type: "ephemeral" }`. In the example, `specText` is a string holding a long technical specification.

```typescript
const response = await client.messages.create({
  model: "claude-opus-5-6",
  max_tokens: 16000,
  system: specText,
  messages: [{ role: "user", content: "List the open questions in this spec" }],
  cache_control: { type: "ephemeral" }, // automatic caching
});
```